**Q: We call several Claude models and never set effort. Are they all getting the same default, and do they all think on every request?**

They differ on both counts. On the Claude API, the effort parameter defaults to `high` for Claude Fable 5.2, and to `medium` for Claude Opus 5.6, Claude Sonnet 5.6, and Claude Haiku 5.5. Effort steers adaptive thinking, the mode in which the model decides how much to think. Adaptive thinking is always on for Fable 5.2, Opus 5.6, and Sonnet 5.6. Haiku 5.5 also has adaptive thinking, but it doesn't carry the "always on" designation that the other three do.